**Q: How do I get skill usage for one specific day from the Claude API?**

Pass the optional `date` query parameter to the Get Skill Usage endpoint. The value is a UTC date in YYYY-MM-DD format, and it can't be earlier than 2026-01-01:

```http
GET /v1/organizations/analytics/skills?date=2026-03-10
```

The day is a UTC day, so it may not line up with the calendar day in your local time zone. `date` selects a single day, while `starting_date` selects a date range, and you use one or the other, never both in the same request. The endpoint is available to organizations on a Claude Enterprise plan and needs an API key with the `read:analytics` scope.